# Prelaunch checklist: self-hosted Claude Managed Agents with PostgreSQL and the `vertex` provider

Work through these checks before starting a self-hosted Claude Managed Agents server that uses `store.backend: postgres` and sends model calls to Google Cloud's Agent Platform with `inference.provider: vertex`.

**Encryption key**

- [ ] `CMA_STORE__CREDENTIALS_ENCRYPTION_KEY` is set. This environment-only key, 32 random bytes in base64, encrypts the credentials stored in the database.
- [ ] More than one copy of the key exists. Losing or overwriting the only copy means losing the credentials that it encrypted.
- [ ] On Kubernetes, the Secret that holds the server's keys has a `CMA_STORE__CREDENTIALS_ENCRYPTION_KEY` entry. The entry must be present, even if it is empty.
- [ ] If the plan is to run without a key through `store.allow_unencrypted_credentials: true`, none of these four cases applies, since each still needs a key: the database has ever had one, the deployment uses Docker Compose, `git.allowed_hostnames` is set, or OAuth credentials are stored without a secret manager.

**Provider settings**

- [ ] `inference.region` (`CMA_INFERENCE__REGION`) names the location. It is required with `vertex`. The `bedrock` provider differs, since it can use the Region that the AWS SDK's default chain finds.
- [ ] `inference.project_id` (`CMA_INFERENCE__PROJECT_ID`) names the Google Cloud project that calls are made in. It can be left out only when the Google credential names a project.

**Request headers**

- [ ] Each fixed value in `inference.headers`, the file-only map of headers added to every model call, is quoted. An unquoted `true` or `0042` stops the server from starting, because YAML doesn't read it as text.

```yaml
inference:
  provider: vertex
  region: "<your-location>"
  project_id: "<your-project>"
  headers:
    x-team-code: "0042"
```